**Questions that come up when reconciling Claude API billing records**

**We used the Claude API a little, but no invoice arrived. Is it missing?**

Check whether the usage came to less than $0.50. That figure is the smallest amount Anthropic's billing system can charge, so invoices below it aren't charged separately. The amount is carried forward, and you will see it as an applied balance on the next invoice.

**An "Applied balance" line appeared. What produced it?**

The line shows that an existing account balance was applied to the invoice automatically, and there are two possible sources. One is a previous invoice under the $0.50 minimum that rolled into this one. The other is a credit the account was carrying, such as one from a credit note or an overpayment.

**Invoice history lists an entry that matches no payment. Were we charged?**

It may be an expired credit grant. The Invoice history section of the Console, which users with the Admin or Billing role can open, includes expired credit grants even though they aren't charges.

**We got a receipt, but no one bought credits. Why?**

Organizations on prepaid billing receive a receipt for every usage credit purchase. Auto-reload buys credits automatically, and each of its purchases generates a receipt in the same way as a manual one.